Dana runs support tooling at a furniture retailer and wants one agent to hand pieces of a large ticket backlog to helper agents. Before she feeds it real work, she needs to confirm that it can delegate at all.

Claude Managed Agents (beta API) answers this in the session object returned by Create Session, `POST /v1/sessions`. When `agent.multiagent` has `type: "multiagent_20261001"`, its `subagents` field says whether the agent can spawn session threads. A value of `type: "enabled"` means it can, and two more fields come with it: `inline_agents`, which covers unsaved agents defined when spawning, and `predefined_agents`, which lists the saved agents it may spawn. A value of `type: "disabled"` means the agent cannot spawn session threads:

```json
"subagents": { "type": "disabled" }
```

Dana should also handle `multiagent` being null, which is what a single-threaded agent returns.